Midway through a weekday morning, a real estate agent named Darnell asks Claude to polish a listing description. The reply he expects does not come. In its place is the line: "Due to unexpected capacity constraints, Claude is unable to respond to your message. Please try again soon." He rereads his request, wondering whether it was too long or whether he has run through his plan's allowance.

The message points to something else, a capacity issue. Capacity issues occur when Claude's infrastructure experiences high demand system-wide, and users chatting with Claude may see this message while capacity is constrained. It differs from the five-hour usage limit messages and from the length limit error, each of which has its own wording. The cause is overall demand across users, so Darnell can keep his request as written and send it again in a few minutes.